**Worked example: a one-day report summarized by `claude-opus-5-6`**

A PHP script builds a text report each morning and asks Claude to summarize it soon afterwards. The report is held in `$content` and is needed for a day at most. The script uses the Claude Files API through `$client->files` in the Anthropic PHP SDK, version 0.43.0 or later, with no beta header.

```php
use Anthropic\Core\FileParam;

$temporary = $client->files->upload(
    file: FileParam::fromString($content, 'report.txt', contentType: 'text/plain'),
    expiresInSeconds: 86400,
);
echo $temporary->expiresAt?->format(DATE_ATOM), "\n";

$message = $client->messages->create(
    model: 'claude-opus-5-6',
    maxTokens: 1024,
    messages: [['role' => 'user', 'content' => [
        ['type' => 'document', 'source' => ['type' => 'file', 'fileID' => $temporary->id]],
        ['type' => 'text', 'text' => 'Summarize this document.'],
    ]]],
);
```

Setting `expiresInSeconds: 86400` makes the file expire 24 hours after upload, and the `echo` line logs that moment. The `?->` operator is there because `expiresAt` is `null` whenever a file has no expiry. Staying off the old `files-api-2025-04-14` header matters for this field, as requests carrying that header get it back only when an expiry is set.

The message points at the upload through a `document` block, with the ID under the PHP key `fileID`, and pairs it with a `text` block holding the instruction. Sent right away, the request falls well inside the file's lifetime. Suppose the script saved the ID and replayed the same message two days later. The file would have expired by then, and that message would fail.